**Can I make Claude Code's main thread *be* my code-reviewer agent rather than delegating to it?**

Yes. Launch with `--agent` followed by the subagent's name:

```bash
claude --agent code-reviewer
```

This starts a session in which the main thread itself adopts that subagent's tool restrictions and model, so the whole session runs as the agent. The flag isn't limited to subagents you defined, since a built-in one such as `Explore` can be passed as well.

To confirm that it took effect, check the startup header, where the agent's name is displayed as `@<name>`. For the command above, you'd see `@code-reviewer`.